**File formats and size limit for an MCP tunnel's CA certificate upload in the Claude Console?**

The **Add certificate** modal window takes a `.pem`, `.crt`, or `.cer` file no larger than 8 kB. There are three ways to supply the certificate:

- Click **Choose file** and select it.
- Drag the file onto the text area.
- Paste the PEM block directly.

The content has to be a `BEGIN CERTIFICATE` block, and anything else is rejected. Private-key material is refused too, so upload the certificate only and never its key. You reach the modal window from the **Certificates** section of the tunnel's detail page. MCP tunnels on Claude Platform, which route traffic to MCP servers in your private network, are in research preview, and managing their certificates requires the admin role.